**Hi! I'm fairly new to PHP and saw `instanceof TextBlock` in a Claude example. What is it doing there, and which `use` lines make it work?**

A reply from the Claude API arrives as content blocks in `$message->content`. The `instanceof` test picks out the text blocks, and `$block->text` holds the words to print. With the Anthropic PHP SDK, the script loads Composer's autoloader and imports three classes: `Client`, `Model` and `TextBlock`.

```php
<?php
require 'vendor/autoload.php';

use Anthropic\Client;
use Anthropic\Messages\Model;
use Anthropic\Messages\TextBlock;

$client = new Client();

$message = $client->messages->create(
    model: Model::CLAUDE_OPUS_5_6,
    maxTokens: 1000,
    messages: [['role' => 'user', 'content' => 'Write a haiku about rain.']],
);

foreach ($message->content as $block) {
    if ($block instanceof TextBlock) {
        echo $block->text . PHP_EOL;
    }
}
```

`Client` lives directly under `Anthropic`, while `Model` and `TextBlock` are under `Anthropic\Messages`.